**`SMART_RECORDING` in Zoom's Windows Meeting SDK: what is it, and what comes out of it?**

It's the AI Companion feature for AI-enhanced recording. The asset it generates is a recording with AI insights. That description appears in the feature summary table of the AI Companion guide for the Zoom Meeting SDK on Windows, included in the Zoom plugin for Claude in Anthropic's knowledge-work-plugins repository. Of the three features in that table, it is the one whose output is a recording: `SMART_SUMMARY` yields a summary document and `QUERY` yields a transcript.